**Q: I grouped my skills by category, like `.claude/skills/tools/code-review/SKILL.md`. My Managed Agents session doesn't list them. Isn't the search recursive?**

It isn't. Claude Managed Agents (beta) looks one directory level deep, at `.claude/skills/<skill-name>/SKILL.md` in the mounted GitHub repository's root. Three layouts that miss session-start discovery are:

- `.claude/skills/tools/code-review/SKILL.md`, which is your case: the extra `tools` folder nests it more than one level deep.
- `.claude/skills/SKILL.md`, because the file has no skill directory of its own.
- `skills/code-review/SKILL.md`, because that `skills` directory is outside `.claude`.

Move your file to `.claude/skills/code-review/SKILL.md`, then create a new session, because the scan runs only once per session, at the start.